An events company opens a new public Slack channel for every conference it runs, each named with an `event-` prefix, and someone has to remember to invite Claude. Meanwhile, the social channels starting with `fun-` are meant to stay Claude-free. **Channel name rules** in Claude Tag, the product that runs Claude in Slack, do this by pattern. A rule is a channel-name pattern that can keep Claude out of matching channels, join it automatically to new public ones, or attach a bundle to every matching channel. A bundle is a set of connectors, domains, repositories, plugins, and instructions.

At `claude.ai/admin-settings/claude-tag`, the admin uses auto-join plus the events bundle for the conference names and a block for the social ones. Auto-join covers new public channels. Most controls there need an Owner or, on the Enterprise plan, the **Claude Tag Admin** permission.